A developer stuck with a documentation backlog and an unexplained cloud bill asks whether AI assistance has shortened either kind of job at a real company. Anthropic's Smartsheet case study gives one figure for each, from Smartsheet's use of Claude Code. Code documentation that previously took two weeks took four hours. Separately, the team built an AWS cost management analysis tool in 30 minutes. That tool was projected to save hundreds of thousands of dollars annually. When the developer passes this to his manager, he should describe the savings as a projection, since that is how the case study states them, while the four hours and the 30 minutes are reported as times for work already done.